Bear, Base and Bull cases, shown as a table or chart, give an equity research initiation report its scenario analysis, and a build-up visual traces the path from today's revenue to projected revenue. Both items sit under Financial Projections, within Growth Outlook, in the initiating-coverage skill's report template that Anthropic publishes in the anthropics/financial-services GitHub repository.